After clicking through the install screens again to bring Claude back to his newsroom's Slack, an editor who doubles as workspace admin isn't sure whether it took. He considers asking the whole staff to report back over the next few hours.

A single test settles it. Once the Claude app has been reinstalled in Slack, mention `@Claude` anywhere in the workspace and watch what Claude Tag does:

- **A reaction on the message followed by a reply** shows that the reinstall worked.
- **A reply saying the workspace isn't set up** means one more step remains. The workspace has to be paired with the Claude organization again. Pairing is the link between a Slack workspace and a Claude organization, and a Slack workspace admin begins it by sending `@Claude connect`.

Any place in the workspace serves for the test mention.